The consolidated dataset of the claude-for-manufacturing plugin has no sensor tab, and its contract says there should not be one. The dataset is therefore not authoritative for high-frequency sensor traces. A spindle-load curve at sub-second resolution is not an entity keyed on an anchor (the anchors are part, production work order, sales order, lot and asset), and folding it in would produce a workbook nobody can open. The `root-cause-capa` skill reads the raw historian export when it needs such a trace.